**One Claude call per chunk, plus one call to merge (Python)**

A 60,000-character legal text leads to four Claude API requests under the Python meta-summarization pattern: three chunks of 20,000 characters get one request each, and a final `client.messages.create` request merges their summaries. The size counts characters, not tokens, and it comes from the default in `chunk_text()`. Every chunk goes through `summarize_document()`. Both stages default to Claude Opus 5.6 (`claude-opus-5-6`) and `max_tokens=16000`. The function that ties them together is `summarize_long_document()`, shown here with shortened prompts.

```python
import anthropic

client = anthropic.Anthropic()


def chunk_text(text, chunk_size=20000):
    return [text[i : i + chunk_size] for i in range(0, len(text), chunk_size)]


def summarize_document(
    text, details_to_extract, model="claude-opus-5-6", max_tokens=16000
):
    details_to_extract_str = "\n".join(details_to_extract)
    prompt = f"""Summarize the following sublease agreement. Focus on these key aspects:

    {details_to_extract_str}

    Sublease agreement text:
    {text}
    """
    response = client.messages.create(
        model=model,
        max_tokens=max_tokens,
        system="You are a legal analyst specializing in real estate law, known for highly accurate and detailed summaries of sublease agreements.",
        messages=[{"role": "user", "content": prompt}],
    )
    return next(block.text for block in response.content if block.type == "text")


def summarize_long_document(
    text, details_to_extract, model="claude-opus-5-6", max_tokens=16000
):
    details_to_extract_str = "\n".join(details_to_extract)

    chunk_summaries = [
        summarize_document(
            chunk, details_to_extract, model=model, max_tokens=max_tokens
        )
        for chunk in chunk_text(text)
    ]

    final_summary_prompt = f"""Combine the following summaries of the document from different truthful sources into a coherent overall summary:

    <chunked_summaries>
    {"".join(chunk_summaries)}
    </chunked_summaries>

    Focus on these key aspects:
    {details_to_extract_str}
    """
    response = client.messages.create(
        model=model,
        max_tokens=max_tokens,
        system="You are a legal expert that summarizes notes on one document.",
        messages=[{"role": "user", "content": final_summary_prompt}],
    )
    return next(block.text for block in response.content if block.type == "text")
```